One morning Felix, on call for a marketplace's CI, found an entry whose clone had failed during the safety scan. He looked in the log for the model's full answer and asked how results get reported at all.

The scan-plugins action from anthropics/claude-plugins-community parses Claude's JSON verdict and redacts credential-shaped strings from it. It emits `::warning` annotations, or `::error` with `fail-on-findings`, with line numbers into `marketplace.json`. It also writes a step-summary table of passes/violations and the network-calls/software-install flags. An entry that cannot be reviewed at all, through a clone failure, excessive size, an error, a timeout or an answer that isn't exactly a verdict, is listed as "not assessed". Under `fail-on-findings` that fails the step instead of passing unreviewed. Felix will find only a short redacted diagnostic in the log, never the raw model output.